Rafael added `Bash(rm *)` to his Claude Code allow rules so firmware builds on his external drive would clean up unattended. Recursive deletes of `/Volumes/USB/build` still stop him.

That path triggers the mounted drive prompt, which appears on macOS, Linux, and WSL. Even with an allow rule for `rm`, Claude Code handles the command as a critical-path removal, like an `rm` on the home directory. The result is a prompt or a denial, depending on the permission mode.

Rafael can approve the prompt to let the `rm` run, or turn the prompt off and start Claude Code from the same shell:

```bash
export CLAUDE_CODE_DISABLE_MOUNTED_DRIVE_RM_PROMPT=1
claude
```

With it off, Manual mode with an `rm` allow rule can still prompt for a target outside his working directories, a target containing `*`, or a critical path such as his working directory itself.